**Signature of a `can_use_tool` handler (Python Agent SDK)**

A `can_use_tool` handler is the async permission callback set on `ClaudeAgentOptions` in the Python Agent SDK. It accepts three arguments: `tool_name` (a `str`), `input_data` (a `dict` with the tool's input) and `context` (a `ToolPermissionContext`). Its return value is either a `PermissionResultAllow` or a `PermissionResultDeny`. All three classes come from `claude_agent_sdk.types`.

```python
from claude_agent_sdk.types import (
    PermissionResultAllow,
    PermissionResultDeny,
    ToolPermissionContext,
)


async def handler(
    tool_name: str, input_data: dict, context: ToolPermissionContext
) -> PermissionResultAllow | PermissionResultDeny:
    return PermissionResultAllow(updated_input=input_data)
```